Nadia builds tutoring software and has feedback on how students should submit homework photos to Model Context Protocol (MCP) tools. She wants to find who runs the effort on user-supplied files, where the conversation happens and how often people meet.

The effort belongs to the MCP File Uploads Working Group, led by Den Delimarsky of Anthropic (GitHub handle `@localden`). The group holds a working session on a biweekly schedule. Each session lasts 30 minutes and is devoted to technical discussion and proposal review. The group's Discord channel is `#file-uploads-wg`, which gives Nadia a place to bring her feedback. Since the group's work is anchored on SEP-2356, "Declarative file inputs," listed as Draft, reading that proposal first will help her frame her comments about photo submissions.